**One-way or two-way: the constructor difference**

A chat bridge for Claude Code has to let Claude answer, while an alert forwarder only delivers events. Both are channels, research preview MCP servers that push events into a session, and both declare `claude/channel`. With `Server` imported from `@modelcontextprotocol/sdk/server/index.js`, the two-way version in TypeScript adds one more capability:

```ts
const mcp = new Server(
  { name: 'your-channel', version: '0.0.1' },
  { capabilities: { experimental: { 'claude/channel': {} }, tools: {} }, instructions: '...' },
)
```

The `tools: {}` entry is `capabilities.tools`. Leaving it out produces a one-way channel.